Delegation, Description, Discernment and Diligence are four competencies for working with AI, and students can learn them in sequence, in a flexible order, or through a deep dive into a single one. Together, these four make up the AI Fluency Framework. Claude Academy has a course for educators who know this Framework and are preparing to teach it to other people.